**Which bucket permissions does the Managed Agents server need?**

*Setting up file storage for self-hosted Claude Managed Agents on Kubernetes. What do I grant, per cloud?*

Grant the access to your server's workload identity, on the bucket that acts as the file store for the Files API (in preview on self-hosted servers). What you grant depends on the provider:

| Provider | Access to grant |
| --- | --- |
| Amazon S3 | Permission to get, put, delete, and list objects, and to abort multipart uploads |
| Google Cloud Storage | The Storage Object User role |
| Azure Blob Storage | The Storage Blob Data Contributor role |

Google Cloud Storage and Azure each take a single named role. On S3 the access is a set of permissions, and aborting multipart uploads belongs in it alongside the four object operations.